**Five concerns for a resilient Zoom meeting system**

Keeping command handling apart from event handling, preventing duplicate creates and duplicate events, centralizing access tokens, absorbing load through queues, and recovering when calls fail or webhooks go missing are the five concerns behind one Zoom integration design. The reference document "Distributed Meeting Creation and Event Processing with Fallbacks", part of the Zoom plugin for Claude in the anthropics/knowledge-work-plugins repository, labels them separation of planes, idempotency and dedupe, token isolation, backpressure and queueing, and fallback mechanisms.